**An inline `rm` that Claude Code can't verify**

Sometimes a script given to a shell with `-c` runs `rm`, and Claude Code is unable to check it. Claude Code then puts the command in the same class as deleting a protected directory like the working directory or filesystem root, which it calls a critical-path removal, and what happens next depends on your permission mode. You can identify this case by the text `This shell -c script runs rm and could not be checked`. When those words appear, go through the script yourself first and approve only afterward.